**Decision guide: which Zoom Team Chat OAuth fix applies?**

A developer whose Zoom Team Chat API integration is failing can sort the problem by symptom. The branches below follow the Team Chat OAuth troubleshooting guide in the partner-built Zoom plugin, which lives in Anthropic's knowledge-work-plugins repository.

*Does the API reply "Invalid access token, does not contain scopes"?*

Scopes are the permissions attached to a token. The guide gives three actions for this message. Add the needed scope in the Zoom Marketplace. Make sure the user authorizes the app again once the scopes have changed. Confirm that Team Chat API calls are being made with the user token.

*Has the access token expired?*

Use the refresh token, the credential meant for obtaining a new access token, to refresh it. Should the refresh itself fail, the guide says the user likely needs to reauthorize.

*Did the OAuth callback succeed while the app still shows no token?*

In this case the checks are all on the app's side. Verify that the callback route performs the exchange of `code` server-side, that `state` gets validated and has not expired, and that the token is persisted wherever the UI expects to find it. The guide names a session, a database, or, for a demo, local storage.

*When must the user be involved again?*

Reauthorization appears in two branches with different strength. After a scope change, the guide tells the developer to ensure that it happens. After an expiry, refreshing comes first, and sending the user back to authorize is the likely next step only when that refresh does not work.